**The working folder in Claude Cowork interview synthesis**

A working folder is a single folder on your machine that holds the files Claude Cowork uses for a task. For interview synthesis, it contains the raw transcripts, the discussion guide and the participant roster. You give Claude access to the folder in the Claude desktop app. Claude reads from it and writes the themed findings doc back into it. Since the folder supplies the context, every transcript is read and nothing depends on memory.